check-personalization is one of six skills in the Order Management for Etsy plugin for Claude. It checks the personalization text in open Etsy orders before the items are made and finds what is missing, unclear or too long. The plugin's listing names sellers who engrave, print or embroider names among the cases the skill is meant for.